**Which Migma tools cover campaigns, editing and export? Exact names, please.**

The Migma email marketing plugin on the Claude marketplace lists three campaign tools: `migma_create_campaign`, `migma_cancel_campaign` and `migma_archive_campaign`. Alongside them are `migma_edit_email` for editing and `migma_add_knowledge_base`. Five more tools handle export. Two are named for file formats, `migma_export_html` and `migma_export_pdf`, and three are named for the email platforms that Migma can push finished emails to: `migma_export_klaviyo`, `migma_export_mailchimp` and `migma_export_hubspot`. Each of these ten names begins with the `migma_` prefix.